`ant beta:sessions:events send` returns 400 `waiting on responses to events [...]` for a `user.message` in the claude-quickstarts `openshell/` demo when `on-work.sh`, the script that runs the session's NVIDIA OpenShell sandbox, exited non-zero on that session's work item. Nothing answered the agent's tool call as a result, and nothing retries it. The runbook's fix is to resolve whatever `on-work.sh` logged and then create a new session.